A Claude Doc is an Artifact whose `artifact_type` is `claude_docs`. On the Compliance API's Download Code Artifact Content endpoint, a request for one must set `multi_file_format=zip`. The response is a ZIP archive of the Doc's text with one Word file per text tab, in tab order, named `NN-<tab id>.docx`, where `NN` counts from `01`. A Doc with a single text tab yields just `01-document.docx`. This ZIP contains no `files.json` index.

```bash
curl "https://api.anthropic.com/v1/compliance/apps/code/artifacts/$ARTIFACT_ID/content?multi_file_format=zip" \
    -H 'anthropic-version: 2026-10-21' \
    -H "Authorization: Bearer $ANTHROPIC_COMPLIANCE_API_KEY"
```